**What exactly shows up in an EFS Transcript?**

We append extra context to user messages before sending them to Claude. Our customer holds their own Enterprise Frontier Safeguards (EFS) bucket, so I'd like to know what their team would see in a Transcript.

**Answer:** A Transcript is a readable copy of prompts and responses, and it shows three kinds of content: Claude's responses, tool calls together with their results, and user messages. Text your platform adds to them is included, so the context you append to a user message appears in the Transcript. The customer's team can read Transcripts in their bucket, which receives them only for requests that lead to a Safety Case.